A bulk price edit in TRES Finance can either fill gaps or replace everything. Gap-filling is the default: only missing fiat values are written, and existing ones stay as they are. Replacing overwrites every fiat value between the start and end dates. In the `bulkFiatEdit` mutation described by the tres-cost-basis skill of the TRES Finance plugin for Claude Code, the switch between the two is `updateExistingFiat`, with `false` for gap-filling and `true` for overwriting.

```json
{
  "assetClassId": 42,
  "currency": "USD",
  "startDate": "2024-01-01",
  "endDate": "2024-01-31",
  "unitPrice": 1.0,
  "updateExistingFiat": true
}
```